**Advisor tool returns 400 after switching the executor to Claude Fable 5.2**

*Changed executor from `claude-opus-5` to `claude-fable-5-2`. Advisor is still Claude Fable 5.1. Now I get a 400. Why?*

The pairing is the cause. With the advisor tool, which is in beta, the executor (the model that handles your request) limits which models can serve as its advisor. A Claude Opus 5 executor allows several, including Claude Opus 5 and Claude Fable 5.1, which is why your old setup ran. A Claude Fable 5.2 executor allows exactly two: Claude Fable 5.2 and Claude Mythos 5.2. Every other advisor produces a 400 error.

Update the advisor's `model` to `claude-fable-5-2` or `claude-mythos-5-2` in the same change that updates the executor. Claude Mythos 5.2 is available only to organizations verified through Anthropic's verification programs.